**Q: A token is a token, right? I was going to count each document once with whatever Claude model is handy and reuse that number everywhere.**

That number won't carry over. The count from `client.messages.count_tokens()` in the Claude API is right only for the model named in the call, because Claude models don't all split text into tokens the same way. The same PDF can come to a different number of tokens on a different model. For example, Claude Opus 4.7 and later models can split the same text into up to about 35 percent more tokens than earlier models. Count each request with the model that will answer it: if `claude-opus-5-5` writes the summary, pass `model="claude-opus-5-5"` when counting.